An admin on Claude Enterprise who wants to review the security controls for Claude in Excel, Word, PowerPoint, and Outlook can look at them in the same place as the rest of the organization's Claude settings. That place is the security center. Anthropic announced the addition in its Claude changelog on December 16, 2026, under the title "Security center now covers Claude for Microsoft 365."